Eight assumptions define each case in a discounted cash flow (DCF) model: revenue growth, EBIT margin, tax rate, depreciation and amortization (D&A) as a percentage of revenue, capital expenditure (CapEx) as a percentage of revenue, net working capital (NWC) change as a percentage of the change in revenue, terminal growth rate and WACC. They go into three separate blocks for Bear, Base and Bull, spread horizontally under a row of projection years such as FY1 and FY2, with a section header above and data rows below. Anthropic's dcf-model skill in the financial-services repository prescribes this layout.